Priya, a support team manager, has two puzzles with her PagerDuty scripts. One script lists incidents but cannot change any of them. Another, run with a colleague's credentials, shows fewer incidents than she expected.

The type of token may explain both. The PagerDuty API reference in the pagerduty-api skill of claude-tag-plugins says that read-only account tokens cannot mutate anything, where mutating means making a change such as creating or updating an incident. It also says that user tokens inherit the user's role, so a Limited User can only see what their teams own.

Priya checks which token each script uses. If the first holds a read-only account token, a call like `PUT /incidents/{id}` cannot update anything, and the script needs a different kind of token. If the colleague is a Limited User, the second script sees only what that colleague's teams own.